**Delegating setup, commits and test runs**

Much of a developer's day goes to chores that surround the code. An environment has to be set up and its dependencies installed. Changes need to be staged and committed with a message that describes them. Test suites must be run, and someone has to work out what the results mean. Each of these jobs can be handed to Claude Code, which takes on such routine work in addition to writing code.